**Reading the latest session without knowing its ID (Python Agent SDK)**

To inspect the messages of the newest session when its ID isn't at hand, look the ID up first. The Python Agent SDK lists sessions newest first, so asking for a single result yields the latest one. Check that the list has an item before indexing it, then hand over the ID to fetch the messages. The lookup is `list_sessions(limit=1)` and the fetch is `get_session_messages()`; both are synchronous.

```python
from claude_agent_sdk import list_sessions, get_session_messages

sessions = list_sessions(limit=1)
if sessions:
    for msg in get_session_messages(sessions[0].session_id):
        print(msg.type, msg.uuid)
```